**Launching browser-based testing for a Python MCP server**

To open a Model Context Protocol (MCP) server for testing in the browser, begin by activating the project's Python environment. Check the README of the project for the precise command that does this. With the environment active, and assuming the server lives in `mcp_server.py`, run:

```
mcp dev mcp_server.py
```

This launches the MCP Inspector, the debugging and testing tool that comes with the Python MCP SDK.